**I registered my account's `tokens.sts.global.api.aws` URL as the issuer. Does that cover projected EKS tokens?**

*Same AWS account, so I assumed one issuer was fine.*

That URL belongs to the STS `GetWebIdentityToken` path. For Claude API Workload Identity Federation with Kubernetes-projected tokens, the federation issuer URL is the EKS cluster's own OIDC issuer, and each cluster has a unique one. Print it with the AWS CLI:

```bash
aws eks describe-cluster \
  --name <cluster-name> \
  --query "cluster.identity.oidc.issuer" \
  --output text
```

You'll get something like `https://oidc.eks.us-west-2.amazonaws.com/id/6FA42E7BFDE8549CB...`. The same value appears as the `iss` claim in tokens projected in that cluster, and the `issuer_url` you register must match that claim exactly. Register one issuer per cluster.